**What a pause in mid-text looks like on the wire**

Text stops arriving, its block closes as unfinished, and two more events follow. That is the end of a Claude API stream that pauses inside a text block with the Resumable Messages beta enabled. After the last `content_block_delta`, the stream sends:

```sse
event: content_block_stop
data: {"type": "content_block_stop", "index": 1, "incomplete": true}

event: message_delta
data: {"type": "message_delta", "delta": {"stop_reason": "max_tokens", "stop_sequence": null, "stop_details": {"type": "max_tokens", "resumption": {"type": "available", "token": "Er0BCkYIBxgC..."}}}, "usage": {"output_tokens": 32768}}

event: message_stop
data: {"type": "message_stop"}
```

The token for resuming is absent from the final event. It sits one event earlier, in `message_delta`.